A career changer has finished a programming course and now uses Claude Code on a side project. She has noticed that she accepts finished code without writing much of it, and she wants a setup that makes her take part. Browsing the plugin marketplace on claude.com, she finds Learning Output Style, a plugin for Claude Code. Its listing describes it as an "Interactive learning mode that requests meaningful code contributions at decision points (mimics the unshipped Learning output style)." The plugin asks her to write code when a real choice has to be made, which suits her aim. The parenthetical tells her where the behavior comes from: the plugin imitates an output style called Learning, which the listing describes as unshipped. She gets the mode by installing the plugin from that listing.